Flicker-free rendering can be switched on in Claude Code without leaving the current conversation, as of release 2.1.110, by running `/tui fullscreen`. That release introduced both the `/tui` command and a `tui` setting. For users who do not want the conversation to scroll automatically while in fullscreen mode, it also provided a config named `autoScrollEnabled`.